Whichever of the web, a mobile app or Claude Desktop a Claude Enterprise member chats from, the organization's own key can encrypt that chat in the unified Claude experience, where chat and Cowork are combined. If the member schedules a task there, the same key protects what the task is called, what it is instructed to do and what its runs contain. Customer-managed encryption keys (CMEK) is the feature that provides this.